Anthropic's October 27, 2025 article "How to integrate APIs seamlessly" describes manually built error handling as the product of painful iteration. It warns that the first retry mechanism a team writes tends to be too aggressive and creates cascade failures. It also warns that the backoff strategy, meaning the rule for how long a client waits before retrying, needs tuning once the team discovers that all clients retry simultaneously during outages.